Retired and curious, Helen wants to try an AI assistant to help write up her grandmother's recipes. She doesn't want to spend money before she knows whether she likes it, and she asks her nephew if there is a way to start without paying.

There is. Claude, the AI assistant trained by Anthropic, has a plan called Free. Anthropic's claude.com homepage says: "The Free plan offers limited use with no payment required." It is one of Claude's six pricing plans, alongside Pro, Max, Ultra, Team, and Enterprise.

Her nephew points out both halves of that sentence. Helen can try Claude on the recipes without making any payment, and the amount she can use it on the Free plan is limited.